To keep an old certificate authority (CA) from being picked up by a fresh install, removal of a Claude Enterprise MCP tunnel ends with deleting the stored credentials on each install. Once the CA is no longer used by any install, backup copies of the credentials go too. A Docker Compose operator types the whole path, so that no unrelated directory named `data` is affected, and removes the install's `data/` directory:

```bash
sudo rm -r /path/to/mcp-tunnel/data
```